**Questions and answers on the Frontify plugin's tools**

*How does the Claude marketplace listing characterize the Frontify plugin?*
Its wording is "a faster, more governed way to create and manage your brand content." The listing also names the plugin's tools, each of which begins with the prefix `frontify_`.

*Which tools relate to review and discussion?*
Workflow tasks are handled by `frontify_create_workflow_task` and `frontify_delete_workflow_task`, and `frontify_add_workflow_checklist_item` is named for adding a checklist item. For comments on assets, the plugin lists `frontify_create_asset_comment` and `frontify_get_asset_comments`.

*What structures can content be organized into?*
Folders, collections and projects each have a creation tool: `frontify_create_folder`, `frontify_create_collection` and `frontify_create_project`. Adding assets to a collection has its own tool, `frontify_add_collection_assets`.

*How are assets labeled?*
Three tools start with "add": `frontify_add_asset_tags`, `frontify_add_asset_targets` and `frontify_add_custom_metadata`. A fourth, `frontify_create_custom_metadata_property`, refers to creating the metadata property itself.

*Which tools show or fetch what is stored in Frontify?*
Assets and templates are displayed through `frontify_display_assets` and `frontify_display_templates`. The retrieval tools include `frontify_get_assets_data` and `frontify_get_brand`, and `frontify_generate_url` is listed for generating a URL.

*Can an export of creative be stopped?*
The plugin lists `frontify_export_creative` for exporting creative and `frontify_cancel_creative_exports` for cancelling such exports.